**Q: For paging through plugin versions in the Claude Plugins API, do I just pass `page=2`, `page=3` and so on?**

No, `page` takes a token, not a page number. Each List Plugin Versions response includes a `next_page` field, which is either a string token or null. To fetch the next page, pass that token as the `page` query parameter, an optional string with a maximum length of 2048. If a response contains `"next_page": "page_MjAyNi0wOS0xNlQxNDowNTowOVo"`, the following request is:

```
GET /v1/organizations/plugins/{plugin_id}/versions?page=page_MjAyNi0wOS0xNlQxNDowNTowOVo
```

Leave `page` out of the first request. When `next_page` is null, there is no token to pass on. The Plugins API is available to Claude Enterprise organizations only.